Is there any published measurement for code jobs too large to read in one go? The lead developer of a music-notation editor asks this before choosing a Claude setup for a full-codebase bug sweep.

The closest match is Anthropic's internal defect-search benchmark, built for work larger than one context window (the text a model can hold at once). Its corpus is about 22 million tokens from 14 public Python package sources, split into 201 parts and carrying 130 planted defects. Grading is deterministic.

Each configuration ran ten times on Claude Managed Agents, for 170 runs in all: 51 on October 27 to 29, 2026, 69 on November 2 to 3, and 50 for Claude Fable 5.2 on November 3 to 4. Those last 50 took place before Claude Fable 5.2 was released, which the developer should note when citing them. The corpus is also Python only.